**Where the Google credential is applied in Claude Tag**

A backend developer at a game studio usually gives scripts access to Google APIs by copying a key file onto the machine that runs them. Asked to let Claude read design documents from team channels, he starts looking for a way to place the key in the environment where Claude works.

Claude Tag handles the key differently. An admin supplies it in the **Custom connector** form, under **Organization settings > Claude Tag > Claude's connectors**, with the credential type **GCP access token (with Service Account Key)** and the key in the **GCP service account key (JSON)** field.

From there, a component called the Agent Proxy injects the credential at the network boundary, outside the sandbox. The connector's **Allowed websites** value, such as `*.googleapis.com`, names the Google hosts that the connector uses.